**I'm building the payload that carries my function's output back to Claude on Amazon Bedrock. Which pieces of information does it need besides the output?**

That payload is a tool result part, `toolResult`, and each one you send to Claude on Amazon Bedrock includes three things:

- The tool use ID, which matches the ID of Claude's original tool use request.
- The actual output from running the tool.
- A status indicating success or error.

For a `get_current_datetime` tool that ran without trouble, the part would carry the ID from Claude's request, an output such as "2025-04-03 12:54:00", and the status "success". When the tool fails, you still build a `toolResult`, with the error text in place of the output and a status that marks the error.